**Flashcards: placing and writing the `auto` policy in Claude Managed Agents**

These cards cover `auto`, the permission policy under which the server evaluates each tool call.

**Front:** Name the three places that accept `{"type": "auto"}`.
**Back:** A toolset's `default_config` (all tools), an individual `configs` entry (one tool), and a custom tool.

**Front:** Which toolset kinds support it?
**Back:** Both `agent_toolset_20260401` and `mcp_toolset`.

**Front:** What is the cost of using it on an `mcp_toolset`?
**Back:** Calls to a third-party service can run with no one reviewing them.

**Front:** From which release does each typed SDK have a type for the policy?
**Back:** Go 1.72.0, Java 2.63.0, PHP 0.48.0 and C# 12.48.0.

**Front:** Write it in Java 2.63.0+.
**Back:** `.permissionPolicy(BetaManagedAgentsAutoPolicy.builder().build())`

**Front:** Write it in PHP 0.48.0+.
**Back:** `permissionPolicy: BetaManagedAgentsAutoPolicy::with()`

**Front:** Write it in C# 12.48.0+.
**Back:** `PermissionPolicy = new BetaManagedAgentsAutoPolicy()`

**Front:** How does Go 1.72.0+ differ from the other three?
**Back:** It fills an arm of the `PermissionPolicy` union, and the type name ends in `Param`: `OfAuto: &anthropic.BetaManagedAgentsAutoPolicyParam{}`.

**Front:** Your Go, Java, PHP or C# SDK is older than the minimum. What are the options?
**Back:** Upgrade it, or build the request with cURL or `ant`.

**Front:** How do Python, TypeScript and Ruby express the policy?
**Back:** They pass `{"type": "auto"}` as an untyped dict, object literal or hash.

**Front:** A Python or TypeScript type checker rejects `{"type": "auto"}`. Will the API reject it as well?
**Back:** No. Those two SDKs type-check the value only from the release that adds it, but the wire API accepts it regardless.